HTTP `503` on a write to the Claude Code Managed Settings API does not prove that the write failed: the change may have applied. Deleting an RBAC Group's Claude Code managed settings with `DELETE /v1/organizations/claude_code/managed_settings/rbac_groups/{rbac_group_id}` is one such write. Sending the request again after a `503` is safe. The API is in beta and is available to Claude Enterprise organizations only.